**Signing a raw Bedrock request to Claude without any SDK**

*A chatty sysadmin:* I've got AWS keys exported on a bare box with nothing but cURL. Surely I don't have to hand-compute signatures just to say hello to Claude?

**Answer:** cURL signs the request for you. Pass `--aws-sigv4` with the region and service, supply the access key and secret through `-u`, and send the session token in the `x-amz-security-token` header. The model ID goes in the InvokeModel path, here Claude Opus 5.6 on the global endpoint, and the JSON body carries `anthropic_version`, `max_tokens` and `messages`:

```bash
curl https://bedrock-runtime.us-west-2.amazonaws.com/model/global.anthropic.claude-opus-5-6/invoke \
  --aws-sigv4 "aws:amz:us-west-2:bedrock" \
  -u "$AWS_ACCESS_KEY_ID:$AWS_SECRET_ACCESS_KEY" \
  -H "x-amz-security-token: $AWS_SESSION_TOKEN" \
  -H "content-type: application/json" \
  -d '{
    "anthropic_version": "bedrock-2023-05-31",
    "max_tokens": 1024,
    "messages": [{"role": "user", "content": "Hello, world"}]
  }'
```